**Q: Claude Tag clones our repo fine but gets a 403 when it pushes. Fix?**

Check whether the repository is **Read-only** in that channel. At that level the Claude GitHub App can clone the repository and read issues and pull requests, but it can't push, open pull requests, or comment, so a 403 on any of those three points here.

Open the channel's page from the **Channels** tab under **Claude's access** in **Organization settings > Claude Tag** and find the repository in the **Claude's access** table. If it's marked **Read-only**, select **Read and write** in the place where its level was set, either the bundle that holds it or the place's **Access** column on the GitHub page. An Owner or a Claude Tag admin sets the level.